# Briefing: How the ai-governance-legal Plugin Reports Missing Governance

**Subject.** The cold-start-interview skill in the ai-governance-legal plugin, part of the `anthropics/claude-for-legal` repository, ends setup by telling the team what its AI governance lacks. Its instruction to Claude is to call out each gap and the risk it creates explicitly: "Don't soften it."

**No model inventory.** A model inventory is a register of the AI a company is running. The skill says a team without one can't do a systematic impact assessment review and can't respond quickly to an incident, and it ranks the gap highest: "That's the first thing to fix."

**No vendor AI terms.** Vendor agreements may contain no AI-specific provisions. In that case, the skill warns, vendors can train on the customer's data, change their models without notice and disclaim all liability for AI errors. Its suggestion is to review the next renewal. The plugin's `/ai-governance-legal:vendor-ai-review` command covers the same three subjects, checking vendor AI terms, such as those in a SaaS agreement, against the team's positions on training on data, liability and model changes.

**No written policy or template.** These two absences are handled as proposed first tasks. For a team with no AI policy, Claude points out that if something goes wrong, "you'll be explaining your governance verbally," and offers to draft one. For a team with no impact assessment template, it offers to build one from scratch, estimated at fifteen minutes.

**Other proposed tasks.** Claude also offers to review a vendor AI agreement waiting in the queue and to triage the use cases raised in the interview, returning a risk tier and an impact assessment checklist for each.